Per-model caches are a property of Claude API prompt caching: changing models in the middle of a conversation loses what was cached. The minimum cacheable prefix length is per-model too, so a short prompt may begin or cease to cache after the change and should be rechecked. When a model switch or top-level `effort` change is wanted regardless, place it where the cache is about to break anyway: between conversations, or on the first request after a compaction, not the request that triggers it.